# A Planning Conversation: Long Support Chats on Microsoft Foundry

Two engineers are planning a chat assistant whose conversations run long. They want threshold compaction, the beta feature that has the API summarize older context once input tokens reach a trigger. Their deployment is Microsoft Foundry (hosted on Azure).

**Ines:** I assumed we'd run Managed Agents, where compaction is always on.

**Tomás:** Threshold compaction isn't listed for Managed Agents on either Foundry variant, Azure-hosted or Anthropic-hosted. The same goes for Claude Models on Google Cloud (Google managed). On all three, the listing covers the Messages API alone, in beta.

**Ines:** So we opt in ourselves.

**Tomás:** Yes. Each request gets a `compact_20260112` edit in `context_management.edits` and the beta header `compact-2026-01-12`.

**Ines:** My prototype uses Claude Opus 5.6. Does that carry over?

**Tomás:** Not on our hosting. Claude Opus 5.6 is listed for threshold compaction on Microsoft Foundry (hosted on Anthropic), but the Azure-hosted variant leaves it out. Claude Opus 4.7, Claude Opus 4.6 and Claude Sonnet 4.6 are in the same position. Saying "Foundry" isn't enough; the hosting variant decides.

**Ines:** What can we pick from?

**Tomás:** Seven models. From Opus there are Claude Opus 5.5, Claude Opus 5 and Claude Opus 4.8. From Sonnet there are Claude Sonnet 5.6, Claude Sonnet 5.5 and Claude Sonnet 5. The seventh is Claude Haiku 5.5.

**Ines:** Then I'll retest the prototype on Claude Opus 5.5, and we keep Anthropic-hosted Foundry as the alternative if we want Claude Opus 5.6.